**Bad and good lines around a tool connection: a comparison**

The gotchas.md file of the smb-onboard skill, part of Anthropic's Small Business plugin, sets bad onboarding lines beside good ones. Two pairs concern the moments just before and just after a business owner connects a tool.

**Before the connection**

Bad: "Let's connect QuickBooks first — that lets me pull your cash position anytime."

Good: "Let's start with your bookkeeping — what do you use?"

The first line picks a vendor and the second asks about a category. The file says the plugin is neutral, under a rule kept in shared/connector-neutrality.md. An owner on Xero who is told to "connect QuickBooks first" hears that their tool is second-class, and an owner with no bookkeeping tool who is told to get a specific one hears an ad. The same pattern covers customer follow-up, where the skill tells Claude to state the function it needs, a CRM and an inbox, and ask what the owner uses without naming a vendor.

**After the connection**

Bad: "Great, QuickBooks is connected! Now let me ask you a few questions about your business."

Good: "QuickBooks is live. Let me pull your last 30 days of cash flow — takes about 10 seconds."

The good version leads into the prove-value step, a demo on the tool just connected. Claude runs cash-flow-snapshot, shows the results and only afterward begins the interview questions. The skill requires this order every time, without exception, even when the connection took a long time. According to the file, the demo makes the owner trust that the setup is worth completing and keeps the skill from being a form-filling exercise. With the bad line, the "aha" moment never lands and the owner leaves not knowing what they enabled.